Surveys were how a mobile-banking software shop measured its adoption of Claude Code: once a month, engineers estimated how much they had used it. The head of developer experience found the answers vague and wanted real numbers feeding her team dashboard.

The Claude Code Analytics API was built for that need. Anthropic launched it on September 10, 2025, enabling organizations to programmatically access usage metrics for Claude Code. The metrics were aggregated daily and included productivity metrics, tool usage statistics, and cost data. Her team could replace the survey with a scheduled script that pulls the figures through this API and charts all three kinds of data. Since the metrics come as daily aggregates, a day-by-day chart suits them.